# Decision guide: the OpenAI SDK compatibility layer or the native Claude API

Anthropic's OpenAI SDK compatibility layer lets existing OpenAI SDK code call Claude models. It is meant mainly for testing and comparing models, and it isn't considered a long-term or production-ready solution for most use cases. These questions help you decide which interface fits.

**Must instructions take effect partway through a conversation?** The OpenAI API accepts system and developer messages at any position. The compatibility layer collects every one, separates them with a single `\n`, and sends the combined string as the top-level `system` field before all messages. Their `content` survives, while their position and `name` do not. The native Claude API offers mid-conversation system messages for this need.

**Do you want to see Claude's thinking?** Responses from the compatibility layer leave it out, and `reasoning_effort` is ignored. Summarized thinking is available from the native Claude API.

**Must tool arguments be strictly validated?** In both `tools[n].function` and the OpenAI-deprecated `functions[n]`, the layer honors `name`, `description` and `parameters` and ignores `strict`. Use structured outputs on the native Claude API when you need strict schema validation.

**Are rate limits the concern?** Requests made through the layer are governed by Anthropic's standard limits for the `/v1/messages` endpoint.

**Is output quality lower than you hoped?** Look at the prompt first. One that went through many rounds of adjustment on OpenAI is probably tuned to OpenAI in particular. Consider revising it for Claude with Anthropic's Prompting best practices guide.